**Troubleshooting: The AI's Help Doesn't Fit Your Research**

These entries draw on the Claude Academy course AI Fluency for Scientists (beta).

**Symptom: answers could apply to any lab.**
The likely cause is missing context. The course teaches that AIs tend to be generic unless they know about a person's work. It covers what an AI needs to know in order to be helpful, and how to make that knowledge persist from one session to the next. One of the things learners build is a workspace where Claude already knows their research.

**Symptom: brainstormed ideas are reasonable but unoriginal.**
The course anticipates this in its exercise for "You at the front," the role in which the scientist frames the question. The learner spends five minutes alone writing notes on how their job might change over the coming year, then puts the same question to Claude with the notes withheld. The five ideas that come back are expected to be sensible yet near what anyone in the field would be told. The next step is to paste the notes into the same chat and ask Claude to build on them.

**Symptom: a new model has high scores, and you can't tell whether that matters to you.**
Public scores say little about your own work, and new models appear often. The course's answer is a personal benchmark of five tasks, which reveals in minutes whether a new model is better at what you do.

**Symptom: new papers in your field go unnoticed.**
The third thing built in the course, besides the workspace and the benchmark, is an agent that finds those papers and reports to you weekly.